If a link to the locally served viewer for a Claude Managed Agents session fails in a second tab, or when first opened after more than two minutes, that is expected. The `ant` CLI issues a single-use address with a two-minute window. Refreshing the tab where it first loaded continues to work, but a different location needs a new run of the command that produced the link, `ant beta:sessions connect <session-id> --web`.